The maker of a crossword app added the standard toolset so that an agent could open word lists. Reading the session afterward, she notices that it ran a command and searched online, which she never set up.

On Claude Managed Agents (beta), the `agent_toolset_20260401` toolset enables all eight built-in tools unless it is restricted:

| Tools | Ability |
| --- | --- |
| `read`, `glob`, `grep` | Read files in the sandbox |
| `write`, `edit` | Change files in the sandbox |
| `bash` | Run any command, including requests to allowed hosts |
| `web_fetch`, `web_search` | Return pages and search results from the web, through Anthropic's servers |

The command came from `bash`, and the search came from `web_search`. Since her agent only needs to look through word lists, she can set `default_config.enabled` to `false` and enable just the file-reading tools it uses.